**Template and design capabilities in Enterprise custom roles**

Custom roles on Claude Enterprise plans include several artifact capabilities besides Artifacts itself. Design, Docs, Slides, Data, and Motion each grant starting artifacts from the template of the same name. Sheets (beta) grants starting spreadsheets, and Whiteboards (beta) grants starting boards. Design systems grants creating and editing design systems. Claude Design [standalone] grants access to standalone Claude Design at claude.ai/design.